**Naming the workspace in an AWS request for memory versions**

On Claude Platform on AWS, the URL for a memory store's version history contains a region and a store ID but no workspace. The workspace ID is sent in a header instead, unlike on Google Cloud (Anthropic managed), where it is part of the URL path. For the beta List Memory Versions endpoint on AWS, that header is `anthropic-workspace-id`, filled here from an environment variable:

```bash
-H "anthropic-workspace-id: $ANTHROPIC_AWS_WORKSPACE_ID"
```